A QA engineer at an insurance software shop needs to upload "Claims Checklist" again, but the name is already taken by last week's upload. Custom skills, the instruction packages an organization creates for Claude, cannot have duplicate display titles. The Claude Cookbook custom Skills tutorial (published October 15, 2025) lays out three ways forward.

The first is to delete the existing skill, which it recommends for testing. Deletion also removes all of that skill's versions. The second is to choose a different title, for example by adding a timestamp or version number. The third is to keep the skill and update it with a new version.

With the Anthropic Python SDK, the first two look like this:

```python
from anthropic.lib import files_from_dir

# Option 1
client.skills.delete(skill_id)

# Option 2
client.skills.create(
    display_name="Claims Checklist v2",
    files=files_from_dir(skill_path)
)
```

Her upload is throwaway test material, so deletion suits it.